A consultancy sells a survey-tabulation product and deploys it wherever each client already buys cloud services. Claude computes the cross-tabs by running code, and the developers have started sketching a home-made sandbox in case some platform or model lacks a hosted one.

They can drop the sketch for the platforms listed here. The code execution tool, which lets Claude run Bash commands and manipulate files in a sandboxed container, is available on every model through the Messages API on the Claude API, Claude Platform on AWS, Claude Models on Google Cloud (Anthropic managed) and Microsoft Foundry (hosted on Anthropic). The request includes a tool entry such as:

```json
{"type": "code_execution_20260521", "name": "code_execution"}
```

Model choice matters in one respect. On Claude Haiku 4.5, programmatic tool calling and REPL state persistence aren't available, so `code_execution_20260120` and `code_execution_20260521` behave like `code_execution_20250825` there.